Testers of a farm co-op's member portal report that Claude says the harvest spreadsheet is done, yet nothing shows up in the server's output folder.

The spreadsheet exists, but in another place. When an Agent Skill, such as the Excel Skill `xlsx`, creates a file during a Claude Messages API request, the file is saved in the code execution container where the Skill's code ran. The response includes a file reference with a file ID.

Getting the spreadsheet onto the server takes two steps. First, extract the file ID from the response. With current code execution tool versions, it is the `file_id` of a `bash_code_execution_output` item inside the `bash_code_execution_tool_result` block. Second, download the file with the Files API. In the Python SDK:

```python
file_content = client.files.download(file_id=file_id)
file_content.write_to_file("harvest.xlsx")
```

Run the download only after confirming that a file ID was found.